**Q: The `fallback` block looks like pure metadata to me. Can't I just move it to the top of the turn, or delete it?**

It does real work, so leave it in place. In server-side fallback (a Claude API beta, header `server-side-fallback-2026-07-01`), the block marks where another model took over a refused request, and the API uses its position to validate the thinking around it. A request that sends thinking from both sides of the block is rejected if the block is missing or has been moved.

When you send the assistant turn back, keep every `fallback` block where it appeared. Also drop `thinking` and `redacted_thinking` blocks that come before the last one, and send the request with a `server-side-fallback` beta.